A design agency is moving its staff from personal Claude accounts into the company organization. The office manager tracks progress by messaging each person to ask whether their chats have arrived.

The Claude Compliance API feed, `GET /v1/compliance/activities`, records each stage. `account_migration_started` means a personal Claude account began migrating: its data, including conversations, projects and files, is being moved from the member's personal account into the organization. `account_migration_completed` means the migration finished and the migrated data is now part of the organization. `account_migration_failed` means it did not complete. Passing these three names in `activity_types[]` produces the progress list she has been building by hand. A different type, `account_deleted`, records a user-initiated self-service account deletion.